Requests in a workspace may be refused when Anthropic loses access to the bucket that holds the workspace's encrypted Sealed Safety Data, and that can continue until access comes back. Customers of the Enterprise Frontier Safeguards (EFS) beta are still able to withdraw that access, on either Amazon S3 or Google Cloud Storage. They do so by working through the "Stop using your bucket" steps in their given order.